Naming a file without quoting it is the simplest way to show Claude content that other people can change and that the user would not expect Claude to trust. The instruction says only that a file such as `CLAUDE.md` should be read with a tool; not a line of the file appears in it. Once the read is carried out, the contents reach Claude in the one place meant for such text, a `tool_result` block.